Whether a stack is brand new or being upgraded determines the remedy for one startup error in self-hosted Claude Managed Agents on Docker Compose (development only). An upgrade must leave `CMA_PG_USER=cma_server` out of `.env` and use the upgrade fix for a missing `CMA_PG_USER`. A fresh install does the opposite: it adds that exact line and reruns `docker compose up --build -d`. The error in question halts `docker compose up` with this text:

```text
required variable CMA_PG_USER is missing a value
```